**Q: People keep mentioning "subagents" in the Claude Agent SDK. I'm new to this. Is that just a fancy name for a function call?**

No, a subagent is a separate agent instance. Your main agent, the one your application starts, can spawn a subagent and hand it a focused subtask, such as reviewing code or running tests.

Developers using the Claude Agent SDK reach for subagents for three main purposes. The first is isolating context, so the subtask's work stays apart from the main conversation. The second is running multiple analyses in parallel. The third is applying specialized instructions to one piece of work without adding those instructions to the main agent's prompt. If your main prompt is growing a long section that matters for only one kind of task, that section is a candidate for a subagent.